**`dir/**` in Claude Code hook `if:` conditions**

`dir/**`, a single-segment path pattern, was narrowed for hook `if:` conditions in Claude Code 2.1.214, released July 18, 2026. It began to match only `<cwd>/dir`, the directory directly under the current working directory. Matching at any depth required a leading `**/`. The change did not extend to `deny` and `ask` permission rules, which kept their any-depth match.

| Pattern | Match in a hook `if:` condition |
|---|---|
| `dir/**` | only `<cwd>/dir` |
| `**/dir/**` | any depth |